**I know a Claude Managed Agents session can't get a budget after it's created. So my deployment without one has to be rebuilt from scratch, correct?**

No rebuild is needed, because that restriction belongs to sessions. In the Managed Agents beta, a deployment, the resource that fires sessions on a schedule, can have a `budget` added where none exists. You can also clear it and add it again later.

A deployment's budget is copied onto each session it fires, where it acts as a hard cap on that session's list-priced spend. The shape matches the session field:

```json
"budget": {
  "type": "limit",
  "max_list_cost": { "amount": "500", "currency": "USD" }
}
```

Since `amount` is in cents, this gives every fired session its own $5 cap.